**The `user.tool_confirmation` event**

`user.tool_confirmation` is the event your client sends to approve or reject a paused tool call in Claude Managed Agents (beta). It applies to calls whose `evaluated_permission` is `"ask"`. Put the ID of the tool-use event in `tool_use_id`, and set `result` to `"allow"` or `"deny"`. A denial can carry an explanation in `deny_message`. One `events` request can hold several confirmations.

```json
{
  "type": "user.tool_confirmation",
  "tool_use_id": "sevt_011CZkZbMpR8aS3Wtv5Yq2Ln",
  "result": "allow"
}
```